**How to turn on citations for a PDF sent to Claude on Vertex AI (Python)**

Citations are references that Claude returns to show which part of a provided document supports its answer. Enabling them takes two extra fields on the document block, the part of a message that carries a file.

**Step 1. Build the document block.** For a PDF, the `source` has type `base64` and media type `application/pdf`, and the file content goes in `data`.

**Step 2. Add `title`.** This field names the document, and the name shows up in the citations Claude returns, so pick one that readers will recognize.

**Step 3. Add `citations`.** Setting it to `{"enabled": True}` tells Claude to track where it finds information.

The finished block, written as a Python dictionary, looks like this:

```python
{
    "type": "document",
    "source": {
        "type": "base64",
        "media_type": "application/pdf",
        "data": file_bytes,
    },
    "title": "earth.pdf",
    "citations": { "enabled": True }
}
```

Both `title` and `citations` sit at the top level of the block, beside `source` and not inside it.

**Step 4. Read the citations in the response.** Each citation for a PDF contains five fields:

- `cited_text`
- `document_index`
- `document_title`
- `start_page_number`
- `end_page_number`

The first field holds the quoted wording, the next two identify the document, and the last two locate the passage by page. With the block above, `document_title` comes back as `earth.pdf`, because that is the value given in `title`.